Transit agencies that subscribe to a service-alert translation product currently email support when they want to cover their own Claude usage. The developer wants agencies to start that process themselves from inside the product.

The fit is Linked billing, a feature of the Claude Platform OAuth beta that bills Claude API requests to a customer's Claude organization after one approval. Its entry point is a button labeled "Link your Claude organization." Place it where customers manage billing or integrations. The button's HTML, colors and logo come ready to copy, so it needs no design work.

When someone at an agency clicks it, the browser sends the click to your back end. The back end starts the approval by sending a pushed authorization request to `auth.claude.com`, and then redirects the browser to the approval page. Endpoints and parameters can change while the service is in beta.